Felix builds a data-conversion tool that has no unit tests, so he assumes Claude Code has no way to confirm its own changes. He does have a folder of known-good output files.

Those files are enough to build on. Claude Code can use nearly anything as a check, on the one condition that Claude can read the result. Options include:

* a test file
* the exit code of a build
* a linter
* a script that diffs output against a fixture, meaning a saved expected result
* a browser screenshot placed beside the mockup

For Felix, a short script comparing the converter's output with his known-good files gives Claude a pass or fail. Once a repo has such a check, the command that runs it is the single most useful line to put in `CLAUDE.md`, the file Claude Code loads into every session.